A workspace created through the Anthropic Terraform provider without any residency settings stores its data in the "us" region (`workspace_geo: "us"`), permits every inference geo (`allowed_inference_geos: "unrestricted"`) and uses "global" when a request names no geo (`default_inference_geo: "global"`). These are the defaults for an omitted `data_residency` argument on the `anthropic_workspace` resource. If residency settings were configured and are later deleted from the Terraform file, the existing value stays in place.